A workflow script in Claude Code holds the loop, the branching and the intermediate results itself, storing those results in script variables. Claude's context therefore holds only the final answer. Subagents and skills work differently, since their intermediate results live in Claude's context window, and agent teams (a lead agent supervising peer sessions) keep theirs in a shared task list. Dynamic workflows are available on all paid plans, with Pro enabling them in `/config`, and through Anthropic API access, Amazon Bedrock, Google Cloud's Agent Platform and Microsoft Foundry.